**Why chained tool calls get slower and use more tokens**

A Claude API application that makes many tool calls in sequence will see wait time and token use grow as the chain lengthens. The cause lies in how each step works: every result is placed in Claude's context, and Claude reasons over it before issuing the following call. Those results cost tokens even though the bulk of them are not used later. This cycle of call, result, reasoning and next call is the round-trip pattern of standard tool use.